**Who fixes it? Routing a `400` from a project report to the right person**

The Usage and Cost Analytics API can group or filter usage and cost by project or by project tag, which is a key and value attached to a project. This reporting is in beta under the header `analytics-usage-cost-2026-08-24`. Its `400` errors have several causes, and they tend to land on different desks.

*The developer goes first.* When the call runs through an SDK or the `ant` CLI, confirm that the installed version is the latest before passing the error to anyone. Two causes can then be fixed in the request alone:

- The grouping exceeds a limit. The error message says which limit, so reshape the request to stay within it.
- The filters carry more than 20 tag values, counted in total. Put fewer values in each request.

*Whoever manages tags comes next.* Grouping by a tag key that the organization never created fails, and the key can be compared with the tag's name at https://claude.ai/admin-settings/tags. An organization without access to project tags also gets a `400`. The support article "Track spend by cost code with project tags" explains who has access.

*Whoever holds the API keys handles the rest.* A parent organization's key can't group or filter by project tag, and the remedy is each child organization's own Analytics API key. The project dimension is less strict. A parent's key fails there when one of the organizations that the request reads has no access to project tags.